The Quality Standards in the Zoom plugin's contributing guide (`partner-built/zoom-plugin/CONTRIBUTING.md` in anthropics/knowledge-work-plugins) open with a "Do" list. It tells contributors to verify all claims with official documentation and to include working, tested code examples. Contributors are also told to document known limitations prominently, link to official resources, and keep examples simple and practical.